**Effort and adaptive thinking: how the two interact (Claude API)**

Effort is the setting to raise when Claude API requests came back without thinking but needed more reasoning. It does not override adaptive thinking, under which Claude skips thinking on requests that it can answer directly. Even the highest effort level carries no promise of a thinking block. Applications on models that use adaptive thinking should therefore handle responses both with and without that block, whatever effort they send.